In the Claude Cookbook recipe "Using Haiku as a sub-agent" (published March 13, 2024), the sample extraction that a Claude Haiku 5.5 sub-agent wrote for Apple's Q1 FY2023 placed a citation under each net sales table. One example names the "Condensed Consolidated Statements of Operations (Unaudited)". The sub-agent also pointed out what was missing: the filing or release date was not explicitly stated, and the PDF covered only Q1 FY2023, with no Q4 FY2023 or full-year figures.